Tax season is over, and a bookkeeper named Farid has two helpers that Claude built for him. He wants one switched off until next year and the other gone for good.

Both are plugins (packages of skills, commands, and connectors) made with **Create with Claude** in claude.ai or the Claude desktop app. Farid opens each from the your plugins page at claude.ai/customize/plugins/yours, then picks the matching action:

* **To disable the seasonal one**: turn off the plugin's toggle, or select **Disable** in its menu, whichever the page shows.
* **To get rid of the other**: open its menu and select **Remove** or **Delete**, whichever the menu shows. This deletes the plugin from his account.